**Q: What does `/security-review` look at when I run it in Claude Code?**

It looks at all pending changes. Running the `/security-review` slash command in Claude Code performs a comprehensive security review of those changes:

```
/security-review
```

The README of anthropics/claude-code-security-review says that Claude Code ships this command by default, and that using it takes nothing more than running it. The same README says the command offers the same security analysis capabilities as the Claude Code Security Reviewer GitHub Action workflow, integrated directly into the Claude Code development environment.